Microsoft Foundry and Amazon Bedrock each have a version floor as credential steps in the Anthropic CLI (`ant`). Foundry requires `ant` 2.6.0 or later and is selected by `ANTHROPIC_FOUNDRY_API_KEY`, `ANTHROPIC_FOUNDRY_AUTH_TOKEN` or `--foundry-resource`; the variable `ANTHROPIC_FOUNDRY_RESOURCE` by itself does not select it. Bedrock requires `ant` 2.15.0 or later and is selected by `ANTHROPIC_BEDROCK_REGION` or `--bedrock-region`. In the first-match-wins order, Foundry is tried before Bedrock.